A food bank's board asks the volunteer who built its shift-signup texting bot a blunt question: will the thing still work in three years? The bot calls Claude Haiku 4.5, and he has been answering "probably."

The model's lifecycle status supports a firmer reply. Claude Haiku 4.5 is marked Active (legacy), which means it is still available but is no longer the current Haiku model. It was released on October 15, 2025, and its retirement is set for not sooner than October 15, 2026, one year later. That date is the earliest possible retirement, not a fixed shutdown day, and it promises nothing about a three-year horizon.

He should consider migrating the bot to Claude Haiku 5.5, the current Haiku model. Anthropic offers a migration guide describing what changes between Claude Haiku 4.5 and Claude Haiku 5.5.